Full coverage of preserved thinking, the feature that decides which returned thinking blocks Claude can use, means every supported model on both the Messages API and Managed Agents. The full model set is Claude Haiku 5.5, Sonnet 5.5, Sonnet 5.6, Opus 5.5, Opus 5.6, Mythos 5.1, Fable 5.1, Mythos 5.2, and Fable 5.2. Two platforms provide all nine through both APIs: Claude Models on Google Cloud (Anthropic managed) and the Claude API.